Sometimes a merge queue empties normally and yet the branch it feeds stays where it was. If the pipeline that runs after merging is the thing failing, the queue has done its work and the blockage sits further along, so the target branch's pipeline gets investigated as a separate incident. This is one pattern in the correlation table of `skills/triage/references/merge-queue.md`, the fictional merge-queue worked example in Anthropic's On-Call Kit, where it is marked as seen 1×.